If an insurer's Claude chatbot states business hours or lists products, those statements should match the information placed in Claude's context every time. If a customer wants a price, Claude should recognize the moment to generate a quote and present an accurate one. Anthropic suggests a 100 percent goal in both cases. Correctness of general company and product details is tracked as response accuracy. Knowing when to produce informational content, along with its relevance and accuracy, is tracked as content generation effectiveness.